# Email reply: your spare machine as a worker host

Hi Marguerite,

Yes, the spare machine can run workers for our self-hosted Claude Managed Agents server. A worker executes the agent's built-in tools, such as `bash`, for one environment, so it first needs an environment and an environment key.

You won't create those in the Claude Console. They come from the admin CLI, `cma-server-admin`, which is at the top of the release archive. Run it from there. This is the form for workers on the machine that runs the quickstart stack, with the server API key piped in:

```bash
echo "$ANTHROPIC_API_KEY" | ./cma-server-admin bootstrap \
  -base-url http://127.0.0.1:8400 -name my-env -key-file -
```

Your workers live on another machine, so `-base-url` changes. Pass the `https` address of the TLS proxy in front of the server. The admin CLI calls the server at that same address, so run it somewhere that can reach the proxy.

Please keep the server API key off the spare machine. The workers belong in a container or VM that holds nothing we need to protect. The command's own output explains why: "the agent gets an unrestricted shell that runs as you and can reach anything you can".

Have the secret manager open before you press Enter. The output shows `ANTHROPIC_ENVIRONMENT_KEY='sk-ant-oat01-...'` once and never again. Save the key, its ID (`etok_...`) and its expiry. After 365 days the key stops working, so we must replace it before that date.

Thanks,
Dev